**I'm new to this API. After I remove a Slack channel from Claude Tag, what does a successful response look like?**

You get HTTP 200 and a small confirmation object called `BetaClaudeTagDeletedSlackChannel`. The beta endpoint `DELETE /v1/organizations/claude_tag/slack_channels/{id}` returns it in this shape, shown with placeholder values:

```json
{
  "id": "id",
  "slack_channel_id": "slack_channel_id",
  "type": "slack_channel_deleted"
}
```

The `type` field is `"slack_channel_deleted"`. The `slack_channel_id` field holds the removed channel's identifier, which starts with `slch_`. The `id` field holds the same identifier but is deprecated, so read `slack_channel_id` in your code. The object confirms that the Slack channel was removed from Claude Tag.